**Q: What fields are in Claude Code's `tool.output` span event, and which need extra settings?**

The event sits on the `claude_code.tool` span in Claude Code's OpenTelemetry traces (beta) and requires `OTEL_LOG_TOOL_CONTENT=1`. With that alone you get:

- `content`: the text that Read returned.
- `output`: for Bash, the combined output with stderr interleaved into stdout. For MCP tools, WebFetch and WebSearch (v2.1.283 or later), it's the result prepared for Claude: text blocks joined by newlines, with images or documents replaced by a placeholder such as `[image]`.

Adding `OTEL_LOG_TOOL_DETAILS` unlocks the rest: `content` for Write (the text it was asked to write), `diff` (the structured patch Edit applied), `file_path` for Read, Edit and Write, and `bash_command`, the Bash command string.